"What did we decide about the Q4 launch?" is the kind of question Claude can answer from what a user actually discussed, provided it can search that user's meeting notes and summaries. That search comes from the connector for TwinMind, the AI meeting memory app, whose Claude marketplace listing uses this question as its example of answers grounded in real conversations.